**Q: How do I see which skills are available to me through the Claude API? Is there an endpoint for that?**

Yes. Call the List Skills endpoint of the Claude API, which is `GET /v1/skills`. It returns a list of skills, and the list is paginated, meaning that results arrive in pages instead of all at once. Each response puts the skills in a `data` array and includes a `next_page` token for fetching the following page.

```bash
curl https://api.anthropic.com/v1/skills \
    -H 'anthropic-version: 2026-10-21' \
    -H "Authorization: Bearer $ANTHROPIC_API_KEY"
```

All three query parameters are optional: `limit` sets the page size, `page` picks a page by token, and `source` filters to user-created or Anthropic-created skills.